An office manager wants Claude to reorder printer paper. The supplier's site asks for a login, then a temporary verification code, then card details at checkout. All three are saved in his 1Password vault, and he expects Claude to use them all.

1Password for Claude covers the first two only. It supports logins and one-time codes (TOTP). Other 1Password item types, such as credit cards and identities, aren't supported. After he approves the request with biometrics, 1Password can fill the login and the one-time code on the page, but the stored card can't be filled through this integration.

1Password for Claude is in beta for paid plans (Pro, Max, Ultra, Team, Enterprise) using Claude Desktop on macOS, and it requires Claude in Chrome. An Owner must enable it on Team and Enterprise plans.